**Q: If I ask Claude about my sleep or heart rate on my Android phone, will it remember that in later chats?**

Not unless you change a setting. By default, Claude doesn't save health information to memory, the feature that lets it build on context from earlier conversations. If you turn on **Include sensitive topics in memory**, Claude may remember health-related context from your conversations. Leave that setting off if you want health details kept out of memory, and turn it on if you'd like Claude to be able to carry them forward.

Reading health data in Claude for Android happens through Health Connect, Android's health data platform. That capability is in beta on Pro, Max and Ultra plans only, for US users on Android 14 or later.